**Stripping defined: the prompt as the Claude API reads it**

Stripping is the removal of earlier thinking blocks by a model that retains reasoning only for the turn in progress. It is the default on Claude Haiku 4.5 and, where platforms still offer them, on Claude Sonnet 4.5, Opus 4.1, Opus 4 and Sonnet 4. Once it happens, the Claude API handles the request as though those blocks had never been part of it. Nothing else is taken out: each `tool_use` block (a tool call), each `tool_result` block (the tool's reply) and all text remain where they were. You don't have to delete any thinking blocks yourself.